A release manager wants his Claude Code marketplace to offer a formatter plugin that has its own GitHub repository. So far he has copied the plugin's files into the marketplace repository by hand after each release.

A `github` plugin source removes the copying, because it tells Claude Code to fetch the plugin from that repository. The `repo` field takes `owner/repo` form, and both `ref` and `sha` are optional:

```json
{
  "name": "formatter",
  "source": {
    "source": "github",
    "repo": "your-org/formatter",
    "ref": "v2.0.0",
    "sha": "a1b2c3d4e5f6a7b8c9d0e1f2a3b4c5d6e7f8a9b0"
  }
}
```

Here `ref` is a branch or tag and defaults to the repository's default branch. The `sha` is a full 40-character lowercase commit SHA. When an entry in `marketplace.json` sets both, Claude Code checks out `sha`.